Viktor's recipe-search server starts fine in development, yet a warning appears in the log and the parameter descriptions he wrote are missing from what the server advertises. Running the compiler produces type errors on his tool registrations. His validation library is at 4.0.

Version 2 of the MCP (Model Context Protocol) TypeScript SDK needs `zod` at `^4.2.0` or later, according to Anthropic's mcp-builder skill. It does not support Zod 3, and Zod 4.0–4.1 schemas fail to type-check in `registerTool`. Such a server can run anyway, because `tsx` skips type-checking. In that case the SDK logs a fallback warning and, before Zod 4.1.13, drops `.describe()` text from the advertised schemas, such as the text in `z.string().describe("Who to greet")`.

Viktor's fix is to raise the range in package.json and reinstall:

```json
"zod": "^4.2.0"
```